A printable transcript generator at a solar installation company crashes on one technician's record while capitalizing the course name. Another transcript prints the word "null" in the column for the date a badge was earned.

Both values are allowed to be empty in a Claude Academy enrollment read through the Admin API. The `course_title` field carries the course's title in English, and it's `null` when the course isn't offered to your organization. The `badge_issued_at` field carries the UTC time when the member got the course's badge, and it's `null` when the member doesn't have that badge.

The generator should test each field before formatting it. When `course_title` is `null`, it can print the enrollment's `course_id`, such as `acco_tk9do23ky8ac`. When `badge_issued_at` is `null`, it can leave the badge column blank.